A hobbyist named Tomasz wants to expose two functions from his greenhouse controller: read the temperature and open a vent. He worries that following a full standard means building sign-in flows, prompt templates and paged lists that he will never use.

The Model Context Protocol (MCP) does not ask that of him. Under specification version 2026-07-28, every implementation MUST support three things: the base protocol (the core JSON-RPC message types), versioning, and the message patterns (request and response, multi round-trip requests, and subscribe and notify).

Everything else MAY be implemented according to the application's needs: authorization, server features, client features and utilities. The design is modular so that an implementation supports exactly the features it needs. Tomasz builds the three required layers, exposes his two functions as tools, which are a server feature, and leaves out prompts and pagination.